Server-sent events are the form in which a streamed Messages API response reaches your code. Each event is a small JSON message with a `type` field, and the response is the series of these events. In Python they start arriving once a request is sent with `client.messages.stream(...)`. One example is the event that closes a content block, which is one stretch of Claude's text or one tool call:

```json
{"type": "content_block_stop", "index": 0}
```